An address whose format fits no recognized network pattern is still a valid counterparty, so it should not vanish from a list of contacts to label. Such an address is exported like any other, with "Unknown" written in the Network column. That is the behavior specified by tres-export-3rd-party-contacts, the skill in the TRES Finance plugin for Claude Code that exports unidentified TRES addresses to XLSX.